**Skill-creator: implement reusable contents first**

The skill-creator skill in Anthropic's financial-services repository says that implementation of a skill begins with its reusable resources: the `scripts/`, `references/`, and `assets/` files identified during planning. It notes that this work may require user input. Its example is a `brand-guidelines` skill, for which the user may need to provide brand assets or templates to store in `assets/`, or documentation to store in `references/`.